Before debugging a Zoom webhook in depth, it is worth opening the app config to see whether Feature/Event subscriptions are enabled and whether the event types the integration needs have been selected and saved. These checks form the event subscription setup step of the Webhooks 5-Minute Preflight Runbook, which belongs to the partner-built Zoom plugin in Anthropic's knowledge-work-plugins GitHub repository.